**Decision guide: does the Cortellis CMC Intelligence connector fit your team?**

The Cortellis CMC Intelligence MCP is a connector that brings Clarivate's regulatory CMC content on drug product requirements into Claude. Four questions help a team judge whether it matches their work.

**1. Who will use it?** The connector is designed for life sciences and regulatory teams. A group in either category belongs to its intended audience.

**2. Which products and stages does the work concern?** Small molecule drug products and biologic drug products are both covered, and for these the content addresses pre-approval and post-approval requirements. A team preparing a product for approval and a team handling one already approved are both working inside that range.

**3. What content does the team have rights to?** The Claude marketplace listing says users can access "subscribed and licensed content" directly within Claude. It makes sense to establish what the team has subscribed to and licensed, since that is the material the listing describes as accessible.

**4. What kind of help is wanted?** By the listing's account, a user poses a question in natural language and receives an accurate answer with references, backed by authoritative regulatory sources, and can work through complex guidance without leaving Claude. The listing characterizes the resulting insights as fast, transparent and compliant. It names three benefits: accelerated research, less manual effort and better-informed decisions. These descriptions are the listing's own claims about the connector.